A response can carry tool blocks and still have stopped for a reason that a hand-written loop has no branch for. Python code streaming from the Claude API should fail at that point without running anything, reporting the value it saw with a line such as `raise RuntimeError(f"stopped early: {response.stop_reason}")`. Only `tool_use` lets execution proceed. One stop reason deserves an explicit error of its own: the turn whose output never matched the schema, which the API reports as `stop_reason == "schema_enforcement_failed"`.